`time_bucket_width` controls whether the usage endpoint of Claude Platform's Usage and Cost Analytics API reports day by day. With the value `1d` and grouping by model, the response is a daily token profile for each model:

```
GET /v1/organizations/analytics/usage
  group_by[]=model
  time_bucket_width=1d
  starting_at=<a UTC midnight>
  ending_at=<a UTC midnight>
  limit=1000
```

Both ends of the range sit on UTC midnights. When `time_bucket_width` is left out, each model gets a single row that covers the entire range. Individual accounts have no credential for this API.